On his first week at a company that builds remote job interview software, a junior engineer is told to wire up an audio control in the React Native app. He asks his mentor what order the code should follow.

His mentor points to the architecture guide for the Zoom Video SDK React Native wrapper, part of the partner-built Zoom plugin for Claude. It lays out a four-step usage pattern:

1. Resolve the helper from context.
2. Call the helper API.
3. Handle the event callback.
4. Update the UI or store.

A helper is one of the wrapper's modules, such as audio, video or chat, exposed through `useZoom()` or the handler. For his task he resolves the audio helper, calls its API, handles the event callback, and updates the interface or store last.